**What reaches the model when you press send**

A high school computing teacher, Mr. Okafor, has just taught character codes. His class knows that "Hi!" can be written as one number per character:

```
string:      "Hi!"
characters:  [ 'H', 'i', '!' ]
numbers:     [ 72,  105, 33  ]
```

A student asks whether that is what Claude receives when someone types "Hello Claude". It is not. A language model such as Claude receives neither the raw string nor one number per character from a fixed table. It does get a list of numbers, but each number stands for a chunk of text, drawn from a vocabulary the model learned.

The term Mr. Okafor needs is *token*: a chunk of text together with its numerical ID. The accurate answer for his student is that the message arrives as a list of token IDs.